Partway through configuring Enterprise Frontier Safeguards (EFS), an admin might be unable to find a control, might see an edit rejected, or might get back an error code. If that admin works at a business that delivers Claude to its own customers, a single page deals with all three situations: error codes, controls that are missing, and changes that were refused. EFS remains a beta feature, offered under the business's agreement with Anthropic. The page to open in any of these cases is the EFS "Troubleshooting" guide for such businesses.